**So I've got people joining my Zoom Video SDK session fine, but I'm not sure how my page is supposed to know when somebody switches their camera on or off. What's the recommended approach?**

Listen for an event. The framework-integrations guide in the partner-built Zoom plugin (Anthropic's knowledge-work-plugins repository) calls this event-driven video rendering and says all frameworks should use it with `@zoom/videosdk`. You register an async handler on the SDK client for the `peer-video-state-change` event:

```typescript
client.on('peer-video-state-change', async ({ action, userId }) => { ... });
```

The payload gives you `action`, describing the change in video state, and `userId`, identifying the participant. Your handler uses those two values to attach or detach that person's video.